# Decision guide: turning Claude Code marketplace auto-update on or off

Auto-update is the background pass in which Claude Code refreshes plugin marketplaces and updates the plugins installed from them. Several controls govern it, and the right one depends on how much you want to change.

**Leave it alone if the default suits you.** Anthropic's official marketplaces, `claude-plugins-official` among them, auto-update by default, and so do marketplaces added from claude.ai. `knowledge-work-plugins` and `first-party-plugins` do not, and neither do most other marketplaces.

**Change one marketplace interactively.** Open `/plugin`, go to **Marketplaces**, and use the auto-update toggle. It writes `autoUpdate` to that marketplace's entry in `known_marketplaces.json`, the per-user record of fetched marketplaces. If your user, project, or local settings also declare the marketplace under `extraKnownMarketplaces`, the toggle writes the value there too.

**Set the value in a settings file.** Put `autoUpdate` on the marketplace's `extraKnownMarketplaces` entry. Claude Code takes the first rule that applies, in this order: the `extraKnownMarketplaces` entry, the `known_marketplaces.json` entry, and finally the default. A settings entry therefore outranks the other two.

**Stop it for all marketplaces.** Any one of these environment variables turns plugin auto-update off for every marketplace and hides the toggle: `DISABLE_UPDATES=1`, `DISABLE_AUTOUPDATER=1`, or `CLAUDE_CODE_DISABLE_NONESSENTIAL_TRAFFIC=1`.

**Keep one of those variables but still auto-update plugins.** Add `FORCE_AUTOUPDATE_PLUGINS=1`, which is the exception to that shutdown:

```bash
export DISABLE_AUTOUPDATER=1
export FORCE_AUTOUPDATE_PLUGINS=1
```